**Same API key means same verification state, right? I saved a checkpoint while checking one child org's Access Transparency log and want to reuse it as the starting point for the next child.**

The key can be shared, but the state cannot. A checkpoint is the signed statement that commits to every entry in one log so far, and each child organization has its own transparency log, origin, and saved checkpoint. A checkpoint saved for one child says nothing about another child's log.

Keep separate state for every child, even when one parent-organization key reads all the enrolled children. In `axt-verify`, a state file that belongs to another origin is a configuration error and produces exit status `2`. The transparency log is in beta.